`SubagentHandback` is the Claude Code tool that delivers a subagent's report. In auto mode, a `PreToolUse` hook that answers a `SubagentHandback` call with `"ask"` doesn't hold it back: no permission prompt appears, and the call runs even if the classifier objects. A hook that needs to stop the call has to return `"deny"`:

```json
{
  "hookSpecificOutput": {
    "hookEventName": "PreToolUse",
    "permissionDecision": "deny"
  }
}
```